Stating a task and learning how it's going both work differently once Claude Managed Agents runs on your own server. The task goes into a `user.message` event. Progress comes from the event stream, and workers get their work by polling. These replace two hosted features that a self-hosted server lacks: session outcomes, which fail with a `400` error when you define one, and webhook notifications, which the server never sends.